The `ci-review` skill of the Claude Security plugin is described as "The scan that the plugin's GitHub Action runs." Its `SKILL.md` file ends, after the list of named paths, with a single line:

```markdown
@${CLAUDE_PLUGIN_ROOT}/skills/claude-security/role.md
```

That line is an @-reference to `role.md`, a file that belongs to the plugin's `claude-security` skill rather than to the `ci-review` folder itself.